**I've integrated plenty of marketplace connectors, and I figured Claude's Upwork plugin is read-only, just get and find calls. Does it have anything that takes action?**

It isn't limited to `get` and `find` tools. The Upwork plugin for Claude lists several tools named for actions:

```
upwork__invite_freelancer
upwork__end_contract
upwork__boost_profile
upwork__confirm_draft
upwork__confirm_attachment_upload
```

Going by their names, these cover inviting a freelancer, ending a contract, boosting a profile, confirming a draft and confirming an attachment upload. The plugin's listing in the Claude marketplace also says that Claude handles the drafting and matching, while hiring, contracts and payments stay on Upwork.